Which company Claude works with in QuickBooks, and what permissions it receives, are decided by the user during a first-time connection. The sequence begins with an Intuit account sign-in when Claude prompts for it, continues with picking the company, and ends with picking the permissions. This happens on first use of Intuit QuickBooks in Claude, a plugin offered in the United States for web and desktop. Having no QuickBooks account yet is not a barrier, since Claude can be asked to help create one.